**How to build the headers for an MCP `tools/call` request**

These steps are required of any Model Context Protocol (MCP) client that sends `tools/call` over the Streamable HTTP transport, protocol version 2026-07-28.

1. Read the values for the standard headers out of the JSON-RPC body, such as `method`, `params.name` and `params.uri`.
2. Add `Mcp-Method`, and add `Mcp-Name` where it applies. Tool and prompt names are only SHOULD-constrained to header-safe characters, so check the name first. A name or resource URI outside the safe set is Base64-encoded and travels as `Mcp-Name: =?base64?{Base64EncodedValue}?=`.
3. Search the tool's `inputSchema` for properties carrying `x-mcp-header`, the annotation a server uses to have a parameter copied into a header. Take the argument at each annotated property's exact property path. When the argument is absent or `null`, the client MUST leave the header out, and the server MUST NOT expect it.
4. Encode each value, which clients MUST do for safe transmission and to prevent injection attacks. Keep a `string` as it is, write an `integer` in decimal (`42`, `-7`), and write a `boolean` as lowercase `true` or `false`. Apply the `=?base64?...?=` form where plain ASCII is unsafe.
5. Append `Mcp-Param-{Name}: {Value}`.

Suppose the tool `execute_sql` has this property in its `inputSchema`:

```json
"region": {
  "type": "string",
  "description": "The region to execute the query in",
  "x-mcp-header": "Region"
}
```

Calling it with `"region": "us-west1"` in the arguments produces these request headers:

```http
POST /mcp HTTP/1.1
Host: example.com
Content-Type: application/json
Accept: application/json, text/event-stream
MCP-Protocol-Version: 2026-07-28
Mcp-Method: tools/call
Mcp-Name: execute_sql
Mcp-Param-Region: us-west1
```